**`group_by[]=cost_type` and `group_by[]=token_type`**

`cost_type` and `token_type` are grouping dimensions found only on `GET /v1/organizations/analytics/cost`, the cost endpoint of Claude Platform's beta Usage and Cost Analytics API. With `group_by[]=cost_type`, each row becomes one row for every cost type. With `group_by[]=token_type`, token cost is divided into one row for every token type. Neither counts toward the five dimensions that `group_by[]` allows. The `limit` parameter ignores them too, so a page may contain more rows than `limit`.